`builtinBrowserBlockedDomains`, the blocked list for the built-in browser in third-party (3P) deployments of Claude Desktop, was extended in v19.9903.0 (2026-12-10). It began applying also when `builtinBrowserDefaultDomainPolicy` is `block`. If Claude can't open a site that the organization allows, the site has to be removed from the blocked list.